Noor, a backend developer at a furniture retailer, has built a few scripts with the Claude Agent SDK and keeps seeing function names that begin with `unstable_v2_` in a colleague's branch. She wants a small, runnable project that shows what these functions do before she reviews the pull request.

The hello-world-v2 example in the anthropics/claude-agent-sdk-demos repository is the place to look. It demonstrates the Claude Agent SDK V2 Session API, and every function in that API carries the `unstable_v2_*` prefix, including `unstable_v2_createSession`, `unstable_v2_resumeSession` and `unstable_v2_prompt`. The example is written in TypeScript, and its file `v2-examples.ts` covers a basic session, a multi-turn conversation, a one-shot prompt and session persistence. After `npm install`, Noor can run `npx tsx v2-examples.ts basic` to watch the simplest case and compare it with her colleague's code.